**Design note: planning the move off Claude Sonnet 5.5**

*Background.* Our document pipeline runs on Claude Sonnet 5.5, released September 28, 2026 and now Active (legacy). It remains available, with retirement not sooner than September 28, 2027. Anthropic recommends considering Claude Sonnet 5.6, the current Sonnet model.

*What stays the same on Claude Sonnet 5.6.* Base price is $2 input and $10 output per million tokens, context is 1M tokens, and synchronous maximum output is 128K. Prompt cache reads cost 5% of base input price on both models.

*What changes.* Claude Sonnet 5.6 has adaptive thinking (the model decides how much to think) always on, while Claude Sonnet 5.5 is not marked always-on. The Claude API default for the effort parameter drops from `high` to `medium`. The knowledge cutoff advances from June 2026 to October 2026.

*Alternatives.* All offer 1M context and 128K output.
- Claude Opus 5.6 costs $4 / $20, with always-on adaptive thinking, `medium` default effort, an October 2026 cutoff and 5% cache reads.
- Claude Fable 5.2 costs $8 / $40, with always-on adaptive thinking, `high` default effort, a June 2026 cutoff and 2.5% cache reads.
- Claude Haiku 5.5 starts from $0.10 / $0.50, with adaptive thinking not marked always-on, `medium` default effort, a June 2026 cutoff and the standard 10% cache reads.

*Open risk.* Our batch jobs use the `output-300k-2026-03-24` beta header for up to 300k output tokens on the Message Batches API. Claude Sonnet 5.5 and Claude Haiku 5.5 are among the models listed for it. Claude Sonnet 5.6, Claude Opus 5.6 and Claude Fable 5.2 are not listed, so we must check their limits first.